Dimakatso Iyer runs her team's Claude workloads on Google Cloud, in the Anthropic-managed setup. She is signed in with the gcloud CLI and wants to delete a skill that a finished project left behind, but the `api.anthropic.com` command a colleague shared does not match her environment.

On Google Cloud (Anthropic managed), the Delete Skill call from the beta API reference goes to `claude.googleapis.com`. The project and workspace are part of the URL, and the bearer token comes from gcloud's application default credentials:

```bash
curl https://claude.googleapis.com/v1/projects/$ANTHROPIC_GOOGLE_CLOUD_PROJECT/locations/global/workspaces/$ANTHROPIC_GOOGLE_CLOUD_WORKSPACE_ID/invoke/v1/skills/$SKILL_ID \
    -X DELETE \
    -H 'anthropic-version: 2026-10-21' \
    -H "Authorization: Bearer $(gcloud auth application-default print-access-token)"
```

Dimakatso fills in her project and workspace ID. The location segment in this URL is `global`, and the familiar `/v1/skills/{skill_id}` path follows `/invoke`.